An opening message, a link message, a follow request, an email request and a public reply are the pieces of text named for a Saypage comment-to-DM automation, which messages Instagram followers after they comment a keyword. Writing those messages and their button labels is one skill's job, along with helping reply to a person who wrote first. In the Saypage plugin's Claude marketplace listing, that skill is dm-writing.